# Following a Click Through the browser-use-demo Container

The `browser-use-demo` in Anthropic's claude-quickstarts repository packs five layers into a Docker container. Tracing a coordinate click from top to bottom shows the job of each one.

**Layer 1, Streamlit interface.** The user interacts here.

**Layer 2, Claude API plus browser tool.** Claude controls the browser through a custom tool that has an explicit input schema, a design that leaves the developer in full control of the tool interface:

```python
browser_tool = BrowserTool()

def to_params(self):
    return {
        "name": "browser",
        "description": BROWSER_TOOL_DESCRIPTION,
        "input_schema": BROWSER_TOOL_INPUT_SCHEMA,
    }
```

Both constants are found in `browser.py`, and they serve as a complete example for anyone starting a browser automation tool of their own.

The tool also adjusts coordinates. The demo's README says that Claude processes 16:9 screenshots at 1456x819 pixels, and it names claude-sonnet-4-5-20250929, claude-opus-4-5-20251101 and claude-haiku-4-5-20251001 as compatible models. The viewport, however, is fixed at 1920x1080. The tool scales from 1456x819 up to 1920x1080 automatically so that the click lands in the right place, using code in `browser_use_demo/tools/coordinate_scaling.py`.

**Layer 3, Playwright with Chromium.** Browser automation happens at this level. The click, like navigate, type, scroll, form_input and the other actions, is a method in `browser_use_demo/tools/browser.py` built on Playwright's async API.

**Layer 4, XVFB.** This layer supplies the virtual display.

**Layer 5, VNC/NoVNC server.** It gives visual access, so a person can see the browser.